Each route to Claude has its own string when an administrator restricts providers in Claude Code (v2.1.285 or later). On AWS, Amazon Bedrock is `"bedrock"`, its Mantle endpoint is `"mantle"`, and Claude Platform on AWS is `"anthropicAws"`. On Google Cloud, Agent Platform (formerly Vertex AI) is `"vertex"`, and the Anthropic-managed Claude Models on Google Cloud is `"anthropicGoogleCloud"`. Microsoft Foundry is `"foundry"`, and a Cloud gateway sign-in is `"gateway"`. The remaining two are `"anthropic"` and `"customEndpoint"`. Regional, FIPS, and private endpoints count as part of a cloud provider's own service. These strings go in the managed `allowedProviders` array.